An executive assistant manages a busy calendar of Webex calls and is checking which meeting operations Claude would have if he added the Webex integration. On the Webex for Claude listing, the Webex Suite MCP's tools, its named operations, include six that relate to meetings:

```
webex-list-meetings
webex-get-meeting-status
webex-get-meeting-summary
webex-manage-meeting
webex-list-recordings
webex-list-transcripts
```

These sit beside the listing's description of its meeting features: viewing upcoming and past meetings, checking who attended and their status, creating or updating a meeting, getting summaries, and accessing recordings and transcripts. The listing says these features come "through a simple ask", so he would type something like its example, "Summarise my last team meeting."